**A colleague says the self-serve HIPAA option in the Claude Console is open to every org, whatever its data retention terms. True?**

Not quite. An organization with a zero data retention (ZDR) arrangement can't use the self-serve HIPAA configuration in the Claude Console, which is the flow where an eligible organization accepts Anthropic's standard Business Associate Agreement (BAA) on its own.

To learn how the BAA applies to an organization with ZDR, read Anthropic's HIPAA Implementation Guide, available at https://trust.anthropic.com/resources. The two arrangements serve different purposes. HIPAA readiness applies broader safeguards, such as encryption, access controls, and audit logging, rather than requiring immediate deletion. An organization that handles protected health information (PHI) should use HIPAA readiness and doesn't also need ZDR.